Dana owns a small sign-printing shop and keeps her prospects in HubSpot. Before letting an assistant rank them, she wants to see which CRM fields get read and how many points each signal is worth.

Those rules are written down in Anthropic's small-business plugin, published in the GitHub repository anthropics/knowledge-work-plugins. The plugin's lead-triage skill includes a reference file at `small-business/skills/lead-triage/reference/hubspot-scoring.md`. It covers three things: the HubSpot field names the skill pulls, the scoring weights it applies, and the defaults for the ideal customer profile (ICP), meaning the kind of company that counts as a good fit. If the owner has not stated an ICP, the default is any industry with 1–50 employees. Dana can read the file to check how a ranking is built.